A startup founder with a wearable sensor asks why the assistant spends effort working out her product's category and finding earlier cleared products before touching the study design. The notes for Claude in Anthropic's clinical-trial-protocol skill, part of the healthcare plugin, explain the priority: for medical devices, predicate devices are critical, and classification determines the regulatory pathway and requirements. In the research step, the FDA Product Classification Database is used to determine the device's class and product code, and the 510(k) Database is used to search for predicates. The possible pathways are 510(k), De Novo, PMA or Exempt, and a 510(k) calls for 3-5 predicates. The founder's class therefore shapes what follows, although the skill's results do not constitute an official FDA determination.